**The same typo fails one command and passes another**

A misspelled field name makes `ant beta:agents retrieve` exit with code 1, print nothing on stdout, and send an error plus the response body to stderr. The identical misspelling on `ant beta:agents list` causes no failure, and each unmatched agent simply prints in full.

```bash
ant beta:agents retrieve --agent-id agent_01... --transform nmae
ant beta:agents list --transform nmae --format jsonl
```

Both follow from how the Claude API's `ant` CLI treats an unmatched `--transform`: strict on response bodies, including a list under `--format raw`, and lenient on list or stream items.